The Intention-to-Treat (ITT) Analysis Dataset, as described in Section 9.3 of the protocol template in Anthropic's clinical-trial-protocol skill (anthropics/healthcare), consists of all randomized participants. A related option is the Modified Intention-to-Treat Analysis Dataset, for which the template offers an example definition: participants who took at least one dose of study intervention and/or have some particular amount of follow-up outcome data.